A beekeeping supply shop's assistant ignores any activity whose ID it has met before. After that filter went in, staff approvals for bulk discounts sometimes vanished: the ID was recorded while the approval was still waiting in line.

In Claude Managed Agents, the same event can reach a client from both the history listing and the live stream, and it may first appear queued, without `processed_at`. Anthropic's Python reference loop (Python 3.11+, `anthropic` 2.19.0+) deduplicates by event ID, yet adds an ID to its `seen` set only once `processed_at` has a value:

```python
if event.id in seen:
    return
if event.processed_at:
    seen.add(event.id)
elif event.type == "user.tool_confirmation":
    return
```

A queued event therefore gets handled a second time when its processed copy turns up. One type gets stricter treatment: a queued `user.tool_confirmation` is skipped entirely, because the server can still drop it, and only its processed copy counts as the decision.